`server-side-fallback-2026-06-01` is the older of two Claude API betas for server-side fallback. It accepts a `fallbacks` list but returns a 400 error for `"default"`. It also returns a 400 error for unsupported `thinking`, effort or task budget, so set the whole field on the entry. An entry's `output_config` replaces the whole object, and `null` counts as not set. The newer `server-side-fallback-2026-07-01` accepts `"default"` and lists, and combines `output_config` field by field. With any other `server-side-fallback` beta, `fallbacks` returns a 400 error.